A retirement specialist wants a range for what a couple's savings might grow to, and she has no interest in the portfolio's investment themes today. In the drift-analysis template of the portfolio-rebalance-review skill in Anthropic's Claude for Financial Advisors plugin, Further reads holds only the reads (analytics platform results) the advisor accepted, so the thematic line stays out.

Three reads are possible: thematic/factor exposure, concentration and flagged issues, and wealth projection. Each is presented as the platform's own finding, never Claude's. Fund-health flags returned by the concentration read move to the Fund health line under Current Allocation, marked †. The wealth projection she asked for gives the platform's percentile bands, nominal and real, over the horizon it used. The template describes them as "a hypothetical range simulated from forward assumptions, not a forecast or a plan result".